**The proxy in an MCP tunnel: what it receives, checks and forwards**

Of the two containers that attach a private network to an MCP tunnel on Claude Platform (a research preview that requires requested access), the proxy is the one that reads requests. It is Anthropic's routing component, and it receives traffic from cloudflared, the tunnel connector, on `localhost:8080`.

What arrives there is still encrypted by inner TLS, a session between Anthropic's back end and the proxy. In that handshake the proxy presents a server certificate, which must be signed by a CA registered on the tunnel. The certificate is the proxy's runtime credential. The other one, the tunnel token, serves cloudflared and authenticates its outbound connection.

You alone hold the certificate's private key. Cloudflare operates the underlying network, while Anthropic provisions and controls the tunnel, but the transport provider has no way to read request or response payloads. The Cloudflare edge servers and cloudflared pass along ciphertext. Inside your network, the proxy is the first point at which a payload becomes readable.

After terminating inner TLS, the proxy must deliver the request to an upstream MCP server, meaning an MCP server in your private network (also called a routed or tunneled MCP server). Every upstream is published as one subdomain under your tunnel domain, so the request's hostname tells the proxy which server is meant. A ticketing server and a wiki server, for example, would have one subdomain each. The proxy also validates that the upstream IP lies in an allowed range. The server's response retraces the route backward, through the proxy, cloudflared and the edge to Anthropic.